**Self-test: decisions and handovers in the claude-api skill's latency workflow**

`latency-optimize` is the claude-api skill's workflow for reducing time per completed task in Claude API applications. Try each exercise before reading its answer.

**1. Name the workflows, other than the sibling `cost-optimize`, to which `latency-optimize` can hand over.**

Answer: `preserved-thinking-migration`, `hillclimb`, `prompt-audit` and `build-eval`, four in total.

**2. A user agrees to a handover. May the agent start billed runs in the new workflow?**

Answer: No. The yes only starts that guide. Its sign-offs and billed runs each keep their own yes.

**3. The agent needs to know the user's cost limit and which of three measured results to apply. How does it ask?**

Answer: It writes up what it found, then makes one call to `AskUserQuestion`, a tool that gathers decisions through questions with concrete options. Both decisions fit in the same call, and each gets two to four options with the recommended one listed first.

**4. Find the flaw in these options for "Which result should be applied?"**

- Result A (Recommended)
- Result B
- Keep the current setup
- Other

Answer: The last entry is unnecessary. The `AskUserQuestion` tool adds a free-text choice by itself, so the agent lists only the concrete options.

**5. The session is a headless run and `AskUserQuestion` is missing. What happens to the decisions?**

Answer: The agent falls back to asking one short question at a time. If the user has said not to wait, it states the assumption it is making and carries on, and billed runs stay inside any budget the user named.